"Hierarchical systems with parallel processing" is a hybrid agent architecture described in Anthropic's Building Effective AI Agents guide. A supervisor agent delegates to specialist agents, and those specialists coordinate parallel workflows. The guide illustrates the pattern with financial risk assessment: a supervisor might delegate to a credit risk agent, a market risk agent and an operational risk agent, and each of the three would run parallel analyses within its own domain.